**Testing an MCP tool at a hand-picked series of load levels**

Suppose a tool should be tested with 10 calls in flight, then 25, 50 and finally 100, with half a minute at each. The MCP Inspector CLI covers all four in a single load test when the levels are written as a list, and every entry becomes its own stage. The flag that takes the list is `--load-steps`, used with `--load`, while `--load-step-duration` gives the seconds per stage.

```bash
mcp-inspector --cli <server> --method tools/call --tool-name search \
  --tool-arg query=mcp --load --load-steps 10,25,50,100 --load-step-duration 30
```